Each assumption of one of your roles by Anthropic leaves an entry in logs that belong to your account. This holds for the Enterprise Frontier Safeguards (EFS) beta when customer-owned storage is an Amazon S3 bucket, where roles that you created are the means of Anthropic's access. An administrator who wants to check those role assumptions looks in AWS CloudTrail.